Carpenters total up board lengths with a workshop assistant on `claude-opus-5-6` that calls a calculator tool. The developer's wrapper attaches a short comment to each returned sum, and the assistant has begun answering with nothing.

For the Claude Messages API, the user message that returns a result should hold only the `tool_result` block. A correct history in Python:

```python
messages = [
    {"role": "user", "content": "Calculate the sum of 1234 and 5678"},
    {"role": "assistant", "content": [
        {"type": "tool_use", "id": "toolu_123", "name": "calculator",
         "input": {"operation": "add", "a": 1234, "b": 5678}}
    ]},
    {"role": "user", "content": [
        {"type": "tool_result", "tool_use_id": "toolu_123", "content": "6912"}
    ]},
]
```

A text block placed right after the `tool_result` makes the history show user text following every tool result. Claude follows that pattern by ending its turn, which yields an empty response with `stop_reason: "end_turn"`. Removing the comment from the wrapper removes the pattern.